To line up with AWS SDK precedence, Claude Code on Amazon Bedrock can take its AWS region from the `~/.aws` config files. It does so only in the case where the `AWS_REGION` environment variable has not been set. A user who wants to know the origin of the active region can run `/status`, which reports it. Both the config-file lookup and the `/status` display were part of Claude Code 2.1.172.